**Q: I've been reading through Claude for Manufacturing, and the shared command-center file sounds like it's fixing an earlier problem. What went wrong that made it necessary?**

The plugin's skills were each inventing their own idea of a command-center page (the Sales, Quality, Operations or Supply Chain page a run feeds), and they shared the same contradiction. They used phrases such as "updates open corrective actions," "updates the maintenance panel" and "attaches the NCR and the 8D." Read literally, those describe writes into an external system. The plugin's binding rule in `artifact-style.md` says Microsoft 365 is read-only by default, so both statements could not be true. `command-center.md` settles the conflict in favor of the read-only rule, on the grounds that it is the platform constraint rather than a preference.